**No way to publish a Claude skill to the organization**

Someone on a Claude Team or Enterprise plan who wants to publish a skill organization-wide, and finds no control for doing so, should first consider who made the skill, since publishing applies to skills the user created. The other possible cause is a Publishing setting that the organization has turned off. For a self-made skill, the next step is to ask the organization owner. The missing control is the "Publish to org" button.